Halfway through building a wedding-planning assistant, a developer notices that chats fall into phases: venue, then catering, then seating. Once a couple books the venue, she wants the long back-and-forth condensed at that exact moment, and so far she has simply been deleting the oldest messages.

On-demand compaction in the Claude API fits, because her application picks the moment. It is a beta feature that needs the `compact-2026-09-04` beta header and a supported model such as `claude-opus-5-6`. When the venue is confirmed, the app sends one request holding the conversation and `"compaction": {"type": "summarize"}`. Claude answers with a summary where a reply would normally be. The summary arrives as a signed `compaction` block, and the catering discussion continues from that block, with the same beta header on each request that carries it.